A user researcher at a travel booking site studies session replays and charts in Amplitude. Before she links her account to Claude, she wants to see whether any available tool mentions replays by name.

The Amplitude connector for Claude, which connects AI workflows to Amplitude's behavior analytics and experimentation platform, has nine tools whose names start with `get_`:

```
get_amp_session_replay_info
get_amp_taxonomy
get_amp_user_data
get_amplitude_agent_analytics_info
get_amplitude_charts
get_amplitude_context
get_data_warehouse_destinations
get_from_url
get_session_replay_timeline
```

Two of them refer to session replay: `get_amp_session_replay_info` and `get_session_replay_timeline`. For her chart work, the name to note is `get_amplitude_charts`. The spelling varies across the group, with three names using `amp`, three using `amplitude` and three using neither, so she copies them exactly from the Claude marketplace listing.